**Caching: timed first, evaluated later**

Caching is the first lever decided in a measured latency search, an eval-based comparison of speed changes on a Claude API workload. The test takes one representative request shape and times it cold against cached, repeated. If kept, caching becomes part of the baseline, the setup that candidates are compared with. The eval still applies: where the search itself turned caching on, the first pass includes one baseline without it.